Nobody at a car-rental company remembers every Claude API feature that its damage-report assistant touches, and the team is about to drop the workspace API key in favor of short-lived tokens from its identity provider. They want nothing to lose access during the switch.

In Workload Identity Federation, a federation rule's `oauth_scope` controls what the minted token can call. Setting it to `workspace:developer`, with the rule in the same workspace as the old key, gives the access that a workspace API key has there: all non-administrative endpoints.

If an audit later shows that the assistant only calls Claude and never manages Files, Skills or other resources, `workspace:inference` is the scope intended for that kind of workload.

During the migration, unset `ANTHROPIC_API_KEY`. It overrides federation entirely, and an empty string can still occupy its slot in the credential order:

```bash
unset ANTHROPIC_API_KEY
```